**We might switch our Claude API audience registration from v1.0 to v2.0 tokens. Will I need new values for the identity matches in my federation rule?**

Matches on `oid`, `sub` and `tid` carry over untouched. Microsoft Entra ID puts the same values in those three claims in both token versions: the managed identity's object ID in `oid` and `sub`, and the tenant ID in `tid`. The version-dependent parts of the Anthropic setup are elsewhere. The issuer becomes `https://login.microsoftonline.com/<TENANT_ID>/v2.0` instead of `https://sts.windows.net/<TENANT_ID>/`, the `aud` value becomes the registration's client ID instead of an identifier URI like `api://<APP_ID>`, and the caller's client ID appears in `azp` instead of `appid`.